The Sunset Boulevard theme in Anthropic's theme-factory skill specifies two fonts, one for each kind of text. Headers are set in DejaVu Serif Bold, and body text is set in DejaVu Sans. The pairing is listed under Typography in `skills/theme-factory/themes/sunset-boulevard.md`, a file in the anthropics/skills repository on GitHub.